Some Claude Code sessions on your own machine have to be carried into a project by hand. In a new or existing project, you either write up what the session did, or you push its branch, add the repository, and name the branch for Claude. This is the path when **Move to project** doesn't appear for the session and one of two conditions holds: you aren't using Remote Control, or your account has **Require trusted devices** turned on. The Projects feature is in public beta.